**A human review default that binds no Workspace**

When a Workspace Policy lets Workspaces have human review either on or off, the policy still carries a default setting of `"enabled"`, `"disabled"` or `"unspecified"`. That setting should not be read as a requirement, because no Workspace is restricted or changed by it. The Claude Compliance API exposes it on `org_workspace_policy_updated` activities from `GET /v1/compliance/activities`: if `human_review` has the type `optional`, the setting is the value of its `default` field.